A moving company's deployment script exports `ANTHROPIC_API_KEY=""` on hosts that are meant to log in with a token. Two apps run there: a Java tool that estimates box counts with Claude and a C# tool that writes customer updates. Someone added code to delete the blank variable first, because the Java app used to treat it as a real key.

That was Java SDK v2, whose `fromEnv()` took an empty value as the key or token. In Java SDK v3, `fromEnv()` regards an empty key or token as unset, in an environment variable or in a system property. C# SDK v13 does the same for an empty `ANTHROPIC_API_KEY` or `ANTHROPIC_AUTH_TOKEN`.

With no credential set in code, both clients skip the blank key and move on to `ANTHROPIC_AUTH_TOKEN`, so the cleanup code can go.